**Where the complete listener details are kept**

Anyone who needs every event type, the full type definitions, error handling patterns, advanced examples or the implementation of ListenersManager for email listeners in Anthropic's email-agent demo is directed to a single document. The demo's listener-creator skill, part of the claude-agent-sdk-demos repository, describes that document as the full specification and places it in the project root under the name `LISTENERS_SPEC.md`.